**Q: New here. What exactly is a "mod" in Claude Code, and when would I want one?**

A mod is a set of JavaScript or TypeScript functions, packaged in a plugin, that Claude Code calls in its own process when an event happens. Those functions are called hooks. Because they run inside Claude Code, they can change tool calls, prompts, commands, turns, and what the interface draws.

Choose a mod when you want a pane, a band above the prompt, a custom command, or to rewrite an event. One example is a pane that charts how full your context is after each request. Mods run with your permissions and aren't sandboxed. They need Claude Code v2.1.287 or later in the terminal, or v2.1.286 or later in the Desktop app.